Billing work in GoHighLevel is split across eight skills in one Claude marketplace plugin. Finding debts falls to `check-unpaid-invoices`, chasing them to `remind-about-invoices`, billing once to `send-invoice` and billing on a schedule to `set-recurring-invoices`. Outside payments go through `record-payment`, income reports through `review-payments`, cancellations through `void-invoice`, and everything outside billing through `more-gohighlevel-tools`. The plugin that bundles them is MakeBox's Invoices & Payments for GoHighLevel.